Claude in Chrome can extend a product comparison that it has already written to a Google Doc. When another candidate turns up, the extension adds that product to the existing document and updates the comparison, with no need to begin again. A follow-up prompt such as "I just found one more laptop option. Can you add it to the doc and update the comparison?" is enough. Claude in Chrome is available to paid plan subscribers.